Session Notes is a small plugin in terms of its contents. Under "What’s included", its Claude marketplace listing names a single component, the file `register.tsx`, which is labeled as a hook. No other component appears in that list. The plugin itself provides a private notepad for each Claude Code session, opened with `/notes`.